**Does the Anthropic PHP SDK work with Microsoft Foundry?**

Yes. Foundry is among the platforms that the Anthropic PHP SDK supports, and it has a dedicated class. A developer whose PHP code should use Claude through Microsoft Foundry imports `Anthropic\Foundry\Client` and obtains an instance from its static `::withCredentials()` constructor, as sketched here with the arguments left out.

```php
use Anthropic\Foundry\Client;

$foundry = Client::withCredentials(/* ... */);
```